`new_tab`, `switch_tab`, `close_tab`, and `list_tabs` are the tab management members of the Claude API's browser use tool (`browser_toolset_20260801`). On success, the result's `content` is exactly one `browser_state` block, the structured report of open tabs, with no text or image beside it; the API writes the text that Claude receives. On failure the shape is reversed: `content` holds ordinary error text, the result sets `is_error: true`, and no `browser_state` block is included.